A solo litigator has four hours with a witness and a draft list of questions that keeps growing. He worries that cutting anything means missing something.

The deposition-prep skill in Anthropic's litigation-legal plugin (claude-for-legal repository) argues for cutting. It treats a deposition outline as oral advocacy, not written, because the outline is read aloud in real time. Its advice is to pick the 3-4 topics that actually matter instead of trying to cover everything. A 200-question outline on a 4-hour deposition makes the lawyer skim, and skimming is how lines of questioning get lost mid-sequence. In oral work, the skill says, "too thorough" reads as unfocused.

Some outlines run long because the record is deep. In that case the skill tells Claude to say so and to flag where the lawyer should collapse the outline.